Where your company uses Claude determines the first click when applying for Enterprise Frontier Safeguards (beta). From Claude Models on Google Cloud (Anthropic managed) or Claude Platform on AWS, begin at https://platform.claude.com/settings/grants, the Console's Grants or Programs page, since no other sign-in is possible. Choose **Open Verification Portal**, then **Apply** on the **Enterprise Frontier Safeguards** card. From Claude Platform, a Console account signs you in directly at https://portal.anthropic.com/programs/efs-application, where new accounts select **Company or organization** and you choose the applying organization. The two paths meet at **Start application**.